A tooling engineer named Marco has just had a new plugin installed on his machine. He wants to see how a fixture plate behaves when its dimensions change, and he asks a colleague whether there is a command he needs to memorize first.

He needs no command. In the Claude for Manufacturing plugin, a person describes the need and the right skill picks it up. The skill for Marco's request is design-space-explore, which generates CAD variants of an existing model in Autodesk Fusion. Its description lists the phrases it is meant to respond to: "explore the design space," "generate variants," "try different wall thicknesses," "run a parameter sweep," and "vary this and see what happens." With his fixture plate open in the Fusion desktop app, Marco can say "run a parameter sweep" and then name the parameters and ranges he wants varied.